**`session.thread_status_running` and `session.thread_status_idle` side by side**

`session.thread_status_running` and `session.thread_status_idle` report a thread's activity on the session stream of a Claude Managed Agents (beta) multiagent session. The running event says the thread started activity. The idle event says the thread is either awaiting input or paused at the budget shared by the whole session. Both include `session_thread_id` and `agent_name`, and the idle event adds `stop_reason`, in the same shape as `session.status_idle.stop_reason`. Inspect that field to learn why the thread stopped; `budget_reached` indicates the budget pause.